# Local runs and CI compared: skipped checks in anthropic-sdk-java

The anthropics/anthropic-sdk-java repository, which holds the Anthropic SDK for Java, includes a module named `anthropic-java-ecosystem-test`. Its job is to verify that the SDK still works for downstream consumers, meaning code that depends on the SDK. It does three things: it runs ProGuard/R8 shrinking checks, it executes a Java consumer on a real Java 8 runtime, and it compiles and runs a Kotlin consumer with the Kotlin 1.8.20 compiler.

The Java 8 check and the Kotlin check both select a JDK 8 via Gradle toolchains. What happens when no JDK 8 exists depends on where the tests run.

| | Local machine | CI |
|---|---|---|
| JDK 8 supply | The contributor installs any JDK 8, for example Temurin 8 | Always provisioned |
| JDK 8 missing | The Java 8 and Kotlin checks are skipped, and `./gradlew test` still works | The run fails |
| Can these checks be silently skipped? | Yes | Never |

A successful local `./gradlew test` on a machine without a JDK 8 has therefore not exercised those two checks.

The repository's CONTRIBUTING.md describes another case in which tests go unexecuted. Most tests run against a mock server generated from the OpenAPI spec, and without one the suite does not merely fail: a large number of tests never run at all. A green result in that situation is not meaningful, and contributors are told to check that the test count looks complete.